**Q: New here. Which permission setting does the Claude in Chrome side panel start on, and will I have to change it again every time I open it?**

In the Cowork side panel, where Claude in Chrome runs as a Claude Cowork session, the default permission mode is "Automatically approve." In that mode Claude keeps working, reviews each action for safety, blocks what it determines to be unsafe, and pauses to ask you when needed.

You won't need to reset anything each time. If you switch to "Manually approve" or "Skip all approvals" from the drop-down menu on the chat input, the side panel keeps your choice for future sessions. On Enterprise plans, the Cowork side panel requires an owner to enable Claude in Chrome and Cowork in the cloud; until then you get the classic experience.